Spotify's manual migration process, as Chief Architect and VP of Engineering Niklas Gustavsson described it to Boris Cherny in an Office Hours interview, had hundreds of teams performing the same operation by hand over thousands of components. This was the practice before Spotify built fleet management, its infrastructure for changing code across all repositories automatically. Each migration took "months and months and months" to finish, the company could do maybe ten a year, and it was barely staying on supported versions of its framework. Migrations also ranked first among the annoyances named in Spotify's internal surveys.